**Q: Am I right that prompt injection doesn't have to come from what the user types, and can also arrive from outside content?**

Yes. Anthropic's "Zero Trust for AI Agents" guide defines prompt injection as an external attacker inserting malicious instructions that cause an AI agent to follow the attacker's commands, and it describes two forms. Direct injection comes through user input. Indirect injection comes through external sources that the agent processes, such as web pages or emails. In both cases the result is the same: the agent ends up carrying out what the attacker wants. The two forms differ in the channel through which the malicious instructions reach the agent.